**Why an ID taken from a URL can be rejected**

Project tags endpoints (beta) in the Claude Admin API expect IDs with a prefix. The ID shown in a classic project's URL doesn't have it, so a request that uses it fails. Sending too many tag keys in one request, putting too many tags on a project, or submitting a malformed body or query parameter fails in the same way. Every one of these returns status `400` with no error code.